**Monthly API credits and charges to a Claude plan**

Monthly API credits, offered for Claude Max, Ultra, and Team plans, appear in a Claude Console organization linked to the plan. API usage in that linked organization is never charged to the Claude plan. The credits themselves, with their amounts and expiry dates, can be reviewed in the Console under Settings > Billing.